**A Word file absent from a project's file uploads**

Someone adds a Word file to a claude.ai project, and a Claude Enterprise integration that keeps only `project_file` entries from List project attachments never sees it. The explanation is conversion: when claude.ai turns a document into text as it is added to the project, the Claude Compliance API lists it among the plain-text documents. Those all carry `mime_type` `text/plain`, even one named `requirements.md`. The attachment `type` to look under is `project_doc`.